**Q: I like the piece I got from the algorithmic-art skill, but I want to see other versions of it. I assume I have to ask Claude to generate a separate file for each one?**

You don't. The HTML artifact produced by the algorithmic-art skill (from Anthropic's anthropics/skills repository on GitHub) includes seed navigation by default. The art uses seeded randomness, meaning a number called the seed fixes the random choices, and the skill requires that the same seed always produce identical output. The artifact has previous, next and random buttons that change the seed, so you can step through variations of the generative art or land on an arbitrary one. All of this exploring happens in the one artifact, without creating multiple files.